A researcher has a single-cell RNA sequencing (scRNA-seq) dataset and wants quality control (QC) and clustering run on it, a UMAP plot (a low-dimensional view of the cells) displayed, and then the marker analysis repeated on the immune cells alone. Anthropic uses this request as the example task for research analysis that runs end to end, through literature, pipelines, figures and writeup, with full provenance. In the product matrix of Anthropic's Claude Science product guide, the surface rated best for such work is Claude Science.